At a logistics company, Priya uses Claude Code with an API key. Whenever she returns from a fifteen-minute stand-up, the first reply is slow, although a friend on a Claude subscription never sees that after a similar pause.

The difference is the default lifetime of the prompt cache, the store of already-processed context that Claude Code reuses between turns. That lifetime is called the TTL (time to live). With an API key, a cloud provider, or usage credits past a plan's limit, Claude Code defaults to five minutes for the main conversation and five minutes for everything else, such as subagents. Her friend's main conversation gets one hour because he is within his plan's included usage.

After fifteen idle minutes Priya's cache has expired, so the next request recomputes the full input. She can change the default by setting `promptCacheTtl` to `1h`, which requires Claude Code v2.1.242 or later.